# The Destination Guard in the MCP Inspector

The MCP Inspector (v2) is a developer tool for connecting to Model Context Protocol servers, including ones nobody has vetted. It therefore treats whatever a server under test sends as hostile input that must be escaped, sandboxed or bounded. OAuth needs particular care, because the server names the URLs used for discovery, registration, token exchange and revocation. A malicious server could name a cloud metadata service instead of an authorization server.

Every Node client of the Inspector, and its web backend, sends that traffic through a destination guard. The guard permits only `http` and `https` and refuses these link-local and metadata addresses:

- `169.254.0.0/16`
- `100.100.100.200` and `192.0.0.192`, metadata services outside that range
- the IPv4-mapped and NAT64 IPv6 forms of those addresses
- `fe80::/10` and `fd00:ec2::254`

Loopback, private (RFC 1918) and CGNAT (carrier-grade NAT) addresses remain reachable, since local and LAN servers are legitimate targets.

The check survives indirection. Each redirect hop is checked again, and a hop to another origin keeps only content-negotiation headers. The address that was checked is the address that gets connected to, so a DNS-rebinding name cannot resolve one way for the check and another way for the connection.

Beyond OAuth, the guard covers Server Card and AI Catalog requests, which the web client routes through its backend.

Three limits apply. The hosting checks' **CORS (this browser)** probe is sent by the page itself, so that the browser's own CORS policy is what gets tested, and it bypasses the guard. The MCP endpoint that you configured is never covered. Finally, behind `HTTPS_PROXY` the proxy resolves hostnames, which makes blocking metadata addresses the proxy's job.